**My PayPal sales from the last days of April don't line up with April's bank entries in QuickBooks. Which date does the month-end-prep skill match on?**

It matches on the deposit date. The settlements reference in month-end-prep, a skill in Anthropic's Small Business plugin, explains that PayPal batches its payouts, so the day a sale happens and the day the money reaches the bank can differ. Its example is a sale on April 28 that may not deposit until May 2. For that reason, when PayPal records are reconciled against QuickBooks bank entries, the reference says to use the deposit date and not the transaction date.